Sometimes the material Claude needs is neither in the prompt nor in the conversation so far, but on a live web page, for example a library's current installation guide. Adding that live content to Claude's context, the information Claude works from during a Claude API request, is a purpose with a dedicated tool. Claude Platform calls it the web fetch tool, and it obtains the content by fetching and reading specific URLs.